The `--plugin-dir` flag of Claude Code loads a plugin from a local directory, and passing it twice loads a plugin together with its dependency (another plugin it relies on). Start Claude Code from your shell like this:

```bash
claude --plugin-dir ./my-dependency --plugin-dir ./my-plugin
```

The copy in `./my-dependency` satisfies the dependency entry that `my-plugin` declares. While you develop the two side by side, you don't have to install the dependency from its marketplace.